**Q: Which git commands does plugin-dev's `/git-status` slash command run?**

The `/git-status` example for Claude Code, from the plugin-dev plugin's command-development skill (anthropics/claude-plugins-official), has four inline bash calls, each written as an exclamation mark followed by a command in backticks:

```markdown
**Current Branch:** !`git branch --show-current`

**Status:** !`git status --short`

**Recent Commits:** !`git log --oneline -5`

**Remote Status:** !`git fetch && git status -sb`
```

These gather the current branch, the short status, the last five commits and the remote status. Its frontmatter scopes Bash to git with `allowed-tools: Bash(git:*)`. After those lines, the command tells Claude to provide a summary of changes, suggested next actions, and any warnings or issues.